**`left_click` in a computer toolset driver**

`left_click` is a tool method on a subclass of `BetaAbstractComputerToolset20260801`, the beta computer use class in the Claude SDKs. In Python, `input.coordinate` holds `[x, y]`, measured as pixel positions in the screenshot image, or `None` for a click at the current cursor. `input.text` names a modifier to hold, such as `"shift"`. The method returns nothing, and Claude reads "Clicked." In this example, `self.display` is your own desktop wrapper:

```python
def left_click(
    self, context: BetaToolsetCallContext, input: BetaComputerLeftClickInput
) -> None:
    self.display.click(input.coordinate, input.text)
```